Late on a Thursday, Wen tweaks one instruction in the proposal-writing plugin she maintains for her consulting firm in Claude Cowork. The change is two sentences long and looks harmless, and she is tempted to send it out to all the consultants right away.

For a shared Claude Cowork plugin, a bundle of skills distributed to a team, the practice is to run evals before every publish. Evals check the plugin against the cases the team cares about, and the eval loop acts as the gate. Every publish includes small edits like Wen's. She runs the evals on the changed version first. If the cases she cares about still hold up, the update can go out. If they don't hold up after the change, she doesn't push it to everyone.